Amara, a site reliability engineer, is building a dashboard of throughput caps across her company's Claude workspaces. She searches for an event meaning "limit created," finds none, and wonders whether new caps go unlogged.

They are logged under a shared type. The Claude Compliance API uses `platform_workspace_rate_limit_updated` both when a workspace rate limit is created and when an existing one is updated. She fetches these with `GET /v1/compliance/activities` and `activity_types[]=platform_workspace_rate_limit_updated`.

Four fields describe the limit. `limiter_type` is a string for the kind of limiter, `model_group` is the model group the limit applies to, `value` is a number holding the new rate limit, and `workspace_id` identifies the workspace. Her dashboard can group records by workspace, model group and limiter type, then plot `value` against the optional `created_at` to show how each cap has moved.